`order_by=updated_at`, paired with one of two time filters, narrows the Compliance API's remote session list to the sessions that have had activity since a given time. The two filters are `updated_at.gte` and `updated_at.gt`, and either one is used together with that ordering. Anthropic added this ability on December 3, 2026. The parameters combine as follows, where `<time>` stands for the chosen starting time:

```text
order_by=updated_at&updated_at.gte=<time>
```